To make Claude Code match an organization's internal policies, an admin of a Claude business plan can deploy settings to every user of the coding agent and enforce them. Tool permissions, file access restrictions and MCP server configurations are among the things that can be set this way. The feature, part of Anthropic's August 20, 2025 announcement, is called managed policy settings.